**Four misconceptions about Claude vision**

**"Only the Opus models accept images."** Five model families support vision, Claude's image input feature:

- Haiku: `claude-haiku-5-5`, `claude-haiku-4-5-20251001`
- Sonnet: `claude-sonnet-5-6`, `claude-sonnet-5-5`, `claude-sonnet-5`, `claude-sonnet-4-6`
- Opus: `claude-opus-5-6`, `claude-opus-5-5`, `claude-opus-5`, `claude-opus-4-8`, `claude-opus-4-7`, `claude-opus-4-6`, `claude-opus-4-5-20251101`
- Fable: `claude-fable-5-2`, `claude-fable-5-1`, `claude-fable-5`
- Mythos: `claude-mythos-5-2`, `claude-mythos-5-1`, `claude-mythos-5`, `claude-mythos-preview`

**"Trying it out means writing code."** Two interfaces take images with no API request to write. On claude.ai, drag a picture into the chat window or upload it the way a file is uploaded. In the Playground of the Claude Console (platform.claude.com/playground), any **User** message block accepts images directly.

**"Every cloud platform limits images to base64."** Base64 means embedding the encoded image in the request body, as opposed to giving a URL or a Files API `file_id`. The base64-only rule is stated for Amazon Bedrock, including bedrock-runtime, and for Claude Models on Google Cloud (Google managed). Vision is a stable feature, and four platforms are listed as stable with no platform-specific notes: the Claude API, Claude Platform on AWS, Claude Models on Google Cloud (Anthropic managed) and Microsoft Foundry.

**"The question has to come after the picture, or results are poor."** The models listed above, such as `claude-sonnet-5-6`, work best when the image content block precedes the text block, and that order is the one to prefer when the use case allows it. The alternatives remain viable: images that come after text, or that are interleaved with it, still perform well.